**Q: I see both /diligence-issue-extraction and /tabular-review in the Corporate Legal plugin for Claude Cowork. They sound like they overlap. Which one do I run?**

Choose by the output you need. `/diligence-issue-extraction` reads documents in the VDR (the data room) and pulls out issues according to your house categories and materiality thresholds. Its findings come back in house memo format, so use it when the deliverable is an issues memo.

`/tabular-review` gives you a grid. Each document gets a row, each data point gets a column, and every cell is cited to its source. That suits a side-by-side comparison, for example the assignment provision across all of the target's contracts. In short, the first skill produces memo-style findings and the second produces a cited table.